A research supervisor is reviewing a valuation and cannot tell where the debt figure or the share count came from. She wants every typed input traceable without chasing the person who built it.

The dcf-model skill in Anthropic's financial-services repository tells Claude to attach a cell comment at the moment each hardcoded value is created, in this format:

```
Source: [System/Document], [Date], [Reference], [URL if applicable]
```

Every blue input cell must have its comment before work moves on to the next section of the model. The skill does not allow deferring comments to the end of the build, and it does not allow writing "TODO: add source" as a stand-in. A reviewer can therefore read the comment on any input and see the system or document, the date and the reference behind it.